A Claude API federation rule (`BetaFederationRule` in the beta API) binds an external OIDC identity to Anthropic and can be enabled for more than one workspace. The OAuth access token that it mints is still scoped to a single workspace. When several are enabled, the caller chooses which one at exchange time. A rule enabled for two workspaces therefore does not produce a token covering both: each minted token applies only to the workspace that the caller selected.